**Bubblewrap and socat in Claude Science on Linux**

Bubblewrap (version 0.8.0 or later) and socat are the two dependencies of the sandbox in the Linux version of the Claude Science desktop app. The app runs them from system folders such as `/usr/bin` and `/usr/local/bin` and doesn't search your PATH. A system-wide install takes root or `sudo` access. Users without it can ask a system administrator or approve a copy of their own, for example one from conda. The standalone app has closed: access ended on December 16, 2026, or January 8, 2027 for Enterprise, and Claude Science is now in Claude.